**After the three-question review in Claude for Nonprofits**

The three-question review for drafts from Claude for Nonprofits in Claude Cowork asks whether each claim is sourced, whether each gap is marked with a bracketed placeholder, and whether any fact appears that you didn't provide. Once you have the answers, decide whether to use the draft, revise it, or start over. The review isn't limited to fundraising. You can apply it to a board update, a job posting, or any other draft.